**Q:** Coming from APIs where I hand the model a reasoning allowance: what number of thinking tokens does Claude's adaptive thinking expect from me?

**A:** None. With adaptive thinking on the Claude API, you set no token budget. On a supported model such as Claude Opus 5.6 (`claude-opus-5-6`), Claude looks at each request and decides two things itself: whether to think before answering, and for how long. A hard request gets the reasoning it needs, and a routine one stays fast.

You still have influence through two controls. Effort, a level from `low` to `max`, changes how often and how deeply Claude thinks. Your prompt is the other control, since wording in the system prompt or user message can ask for more or less deliberation.